**`axt-verify` releases that predate a leaf version**

`axt-verify`, the open-source verifier Anthropic publishes for the Access Transparency transparency log (beta), rebuilds each event's log entry, called a leaf, and tests it against an inclusion proof. Every leaf carries a version. When the installed release cannot rebuild one of those versions, each event stored under it is reported as an inclusion proof that does not reproduce the signed root hash, and the exit status is `1`. This resembles tampering, but the cause is the missed upgrade. Running a release that rebuilds the version clears those failures.